**How an MCP server signals that it is ending a subscription**

A Model Context Protocol (MCP) server that is shutting down has to tell listening clients that their subscriptions are over. An HTTP client sees the SSE (`text/event-stream`) stream close. A STDIO client, working on one shared channel, receives `notifications/cancelled` carrying a reference to the subscription's request ID. SEP-2575 ("Make MCP Stateless", Final, created 2025-06-18) makes these signals mandatory whenever a server tears down a `subscriptions/listen` subscription. For changes after finalization, the current specification and its changelog apply.